# Deliver or Fix? A Decision Guide for a Finished Initiation Report

The initiating-coverage skill in Anthropic's anthropics/financial-services repository (equity-research plugin) ends Task 5, Report Assembly, with a quality checklist. Its rule for Claude is that a single failed item blocks delivery until it is fixed. The questions below cover four parts of that checklist, and a "no" to any of them means the report goes back for repair.

**Is the report the right size?** Count pages (30-50), words (10,000-15,000), embedded charts (25-35) and tables (12-20). A 28-page draft, for example, fails.

**Do the numbers hold?** Compare them with the financial model, which they must match exactly. Check that revenue is the same in every table and paragraph, that the price target equals the one in the valuation analysis, that growth rates are computed correctly, and that percentages add to 100% where applicable.

**Can a reader trace every source?** All figures and tables need source lines. The "Data Sources & References" appendix must date each source and group them by category: SEC filings with EDGAR links (10-K, 10-Q, DEF 14A, 8-K), earnings calls with transcript links, company materials (investor presentations, press releases), industry reports (Gartner, Forrester, etc.) and news articles. A URL left as plain text fails, since all of them must be clickable. Test 5-10 hyperlinks chosen at random to see that they work.

**Are the pages dense enough?** Look for 60-80% page density, both text and visuals on each page, and a chart every 200-300 words. Warning signs are a page holding one chart alone, a run of text-only pages, or charts bunched at the end of a section.